# Code review: scheduling the Accounting Email Listener hourly

A pull request changes the Accounting Email Listener, the Python script in the email-agent demo of anthropics/claude-agent-sdk-demos that labels accounting mail in Gmail as 'finance'. The author wants hourly checks through cron and a new label color.

**Comment 1: the crontab line.** The entry, added through `crontab -e` and shown here with a placeholder path, has the right shape. It uses the hourly schedule, changes into the email-agent directory and runs the script:

```bash
0 * * * * cd /path/to/email-agent && /usr/bin/python3 accounting_email_listener.py
```

**Comment 2: the mode.** `main()` in `accounting_email_listener.py` still contains the default:

```python
listener.run_continuous(check_interval_minutes=5)
```

That is continuous mode, which keeps running and checks every 5 minutes. Cron jobs suit single run mode, which runs once and exits. Please replace the call with:

```python
listener.run_once()
```

**Comment 3: the color.** The description promises a new color, but `create_or_get_label()`, the method where the label's color is set, is unchanged:

```python
'color': {
    'backgroundColor': '#16a765',
    'textColor': '#ffffff'
}
```

Edit the hex value there to move away from the green background.

**Comment 4 (blocking): staged files.** The branch includes `credentials.json` and `token.pickle`. These contain sensitive data and must never go into version control. Remove them from the change and list them in `.gitignore`, together with `processed_emails.json`:

```bash
echo "credentials.json" >> .gitignore
echo "token.pickle" >> .gitignore
echo "processed_emails.json" >> .gitignore
```